The largest jobs at an architecture firm's specification-writing tool sometimes run until the Claude API's server time limit and end in a `timeout_error`. The developer would like those jobs to finish as a normal response that the code can inspect.

Resumable Messages, a beta feature of the Claude API, changes that ending. Once it is enabled, a request that reaches the server's time limit returns HTTP 200 with `stop_reason: "server_timeout"` in place of the `timeout_error`. Some exceptions apply, so not every case is covered.

Enabling it has a consequence for the firm's code. A 200 status no longer shows by itself that the request avoided the limit. After each call, the tool checks `stop_reason` and treats `"server_timeout"` as a sign that the server's time limit cut the request short.